When a system is being held together by a workaround, the oncall handoff report lists that workaround among the items still open. Its entry must answer two questions for the incoming oncall: what removes the workaround, and when that happens. The requirement appears under the Open items heading in the report template that Claude follows for the `oncall-handoff` skill of Anthropic's claude-tag-oncall plugin.